**Q: Harmonic for Claude: which tools handle enrichment and direct lookups?**

The Harmonic listing in the Claude marketplace has two enrichment tools, one for companies and one for people:

- `enrich_company`
- `enrich_person`

It also has three lookup tools:

- `get_companies_by_id`
- `get_persons_by_id`
- `get_investor_by_canonical`

The naming is worth reading closely. The company and person lookups are plural and end in `_by_id`, and the person tool says `persons`, whereas Harmonic's list tools such as `create_people_list` say `people`. The investor lookup is singular and ends in `_by_canonical`. Investors have a lookup tool among these five, but the two enrichment tools are named only for companies and people.